Every month a bookkeeper at a veterinary clinic chain wants to read each shell command before an agent rewrites the appointment ledger files. The developer planned to let the server's own risk check stand in for her review, reasoning that anything harmful would be caught.

That plan leaves her out of the loop. In Claude Managed Agents (beta), the `auto` permission policy has the server decide whether to allow, deny, or ask about each call, and it is not a human checkpoint. When the server allows a call, no person reviews it, and what it does might not be reversible. The policy that makes each call wait for approval is `always_ask`. In a Python `tools` configuration:

```python
tools = [
    {
        "type": "agent_toolset_20260401",
        "default_config": {"permission_policy": {"type": "auto"}},
        "configs": [
            {"name": "bash", "permission_policy": {"type": "always_ask"}},
        ],
    },
]
```

Now each `bash` call pauses until the application sends a `user.tool_confirmation`.